**Pull request description: suspend the message thread while a call runs across a compaction block**

*Problem.* Our research agent uses three Claude Messages API features together: message threads (beta, header `message-threads-2026-08-12`), which store the conversation server-side between requests; async tools, whose calls can still be running after a turn ends; and the `compact_20260112` edit, sent in the one form that compaction at a token threshold allows on a thread. The agent kept continuing its thread after every `compaction` block, including blocks at which an async call had not finished.

*Change 1: leave the thread.* When a call is still running at a `compaction` block, the next request now omits `thread` and sends the full conversation. The `compact_20260112` edit stays in the request. Messages that came before the block are retained, and the block is passed back after them.

*Change 2: decide when to return.* The agent remains threadless until it sees a later `compaction` block that passes two checks:

- the block has a summary;
- no async call is running at that block.

A block that fails either check leaves the agent in threadless mode. Once a block passes both, the next thread starts from that block alone.

*Change 3: tools on the new thread.* Returning means a fresh request with `"thread": {"type": "create"}`, and that request now builds `tools` from the complete list, wait tool included. The wait tool has to be declared at creation, since continue requests can't send `tools` and offer no later chance to add it.

*Tests added.* One case has a call running at two consecutive blocks, one has a later block without a summary, and one asserts that the wait tool appears in the returning create request.